**Is `AnthropicAWS` the new name for the Bedrock client?**

*Spotted `AnthropicAWS` in the Anthropic Python SDK. We use Amazon Bedrock, so I assume it's a rename and we should migrate.*

It isn't a rename. `AnthropicAWS` serves Claude Platform on AWS, which the SDK treats as a different integration from Amazon Bedrock, with a separate pip extra.

If you are on Bedrock, stay with `AnthropicBedrockMantle` or `AnthropicBedrock` and install `pip install "anthropic[bedrock]"`.

Should you adopt Claude Platform on AWS, run `pip install "anthropic[aws]"` and use `AnthropicAWS`, which is in beta. Give it a workspace ID through the `workspace_id` constructor argument, or set `ANTHROPIC_AWS_WORKSPACE_ID` in the environment:

```python
from anthropic import AnthropicAWS

client = AnthropicAWS(workspace_id="your-workspace-id")
```